`ttl: "1h"` selects the 1-hour lifetime for a Claude API prompt cache entry, and it lets an application re-warm less often. Entries written by a `max_tokens: 0` pre-warm expire under the same TTL (time to live) rules as other entries. On the default cache, holding an entry through idle gaps takes a re-warm at least every 5 minutes. Scheduled re-warms are needed only when gaps in traffic exceed the TTL, since real requests arriving more often than every 5 minutes keep the cache warm by themselves.